While setting up a Claude for Government organization, an owner may want to see all the seat tiers that the organization has available. The organization setup wizard, which guides owners through what remains before the team can use Claude, shows the complete list of them. The step that holds this list is called **Seat tiers**.